# How to triage a Claude Code plugin error by its wording

Work from the exact text of a Claude Code plugin error, because the wording shows what failed.

**1. Check whether the shell rejected `/plugin`.** These messages all mean that the slash command was typed at a shell prompt:

* Zsh: `zsh: no such file or directory: /plugin`
* Bash: `bash: /plugin: No such file or directory`
* PowerShell: `The term '/plugin' is not recognized as the name of a cmdlet`

`/plugin` belongs to Claude Code and isn't a program. Run `claude` and type the command in the session, or use `claude plugin install <plugin>@<marketplace>` in the shell without starting a session.

**2. Check whether the shell rejected `claude` itself.** If `claude plugin install ...` returns `claude: command not found`, the binary couldn't be located. On Windows, look for `'claude' is not recognized as the name of a cmdlet` or `'claude' is not recognized as an internal or external command`. Rewriting the plugin command won't help, since it isn't the cause. Verify your PATH and then retry.

**3. Look for a hooks module message.** Both `hooks module not loaded` and `hooks module did not load` indicate that the plugin is a mod, so troubleshoot it as a mod that doesn't load.

**4. Match any other message to its stage.** The stage that raises an error can differ from the command you entered. Marketplaces are the catalogs that plugins are installed from, so an install can fail simply because a marketplace is missing. Treat that case as a problem with adding a marketplace.